A workplace technology manager at a law firm on Claude Enterprise is asked by a paralegal what her spending cap will be once its automatic increase is undone. An automatic raise is set on a member's per-user limit when her increase request is approved automatically, and Anthropic reverts it some time after the raise's `expires_at` unless the limit is set to a different amount first.

In the Claude platform's organization API, `SpendLimitAutoRaiseRevertsTo` describes what that revert does, and it takes one of two forms. `SpendLimitAutoRaiseRevertsToAmount` restores the member's earlier per-user amount. `SpendLimitAutoRaiseRevertsToInherited` removes the limit so that an inherited one applies again.

The manager checks which form applies. In the first case the paralegal returns to her earlier personal amount, and in the second her per-user limit is removed and the inherited limit governs her spend.